**Beginner question: my requirements file lists `anthropic[bedrock]`. Does that cover Claude Platform on AWS too, given it's all AWS?**

Claude Platform on AWS has its own Python extra. Change the entry to `anthropic[aws]`, then build the platform-specific client:

```python
from anthropic import AnthropicAWS

client = AnthropicAWS()
```

`AnthropicAWS` takes over from whichever client your Amazon Bedrock code creates today. On `bedrock-mantle` (Bedrock's Messages API integration) that is `AnthropicBedrockMantle`. On `bedrock-runtime` (InvokeModel and Converse) it is `AnthropicBedrock` or the Bedrock SDK.

Keep in mind that the platform-specific client for Claude Platform on AWS is in beta. The package name and the class name both change, so update the dependency and the import together.